**Q: Go and C# both capitalize their SDK calls, so are the agent memory methods named identically in the two?**

Only partly. For Claude Managed Agents memory stores (beta), both SDKs share the `client.Beta.MemoryStores.Memories` prefix, but two of these three verbs differ:

| Action | Go | C# |
|---|---|---|
| Create a memory | `client.Beta.MemoryStores.Memories.New()` | `client.Beta.MemoryStores.Memories.Create()` |
| Fetch a memory | `client.Beta.MemoryStores.Memories.Get()` | `client.Beta.MemoryStores.Memories.Retrieve()` |
| Change a memory | `client.Beta.MemoryStores.Memories.Update()` | `client.Beta.MemoryStores.Memories.Update()` |

Go says `New` and `Get` where C# says `Create` and `Retrieve`, and `Update` is the same in each. The field names also match across the two languages: a memory's location is `Path` and its text is `Content`, both capitalized.